# Choosing a Claude Tag review prompt for recurring or multi-document work

Claude Tag reviews documents held in a tool connected to a Slack channel, checks them against a checklist or policy, and posts findings in the thread. Besides checking a single document, it handles four larger situations. Each has a detail that the `@Claude` message should name.

| Situation | Review type | What to name |
| :- | :- | :- |
| A folder of documents all needs the same check | Batch review | The folder and the policy |
| A list of filings each needs a verdict | Filing list | The list and the folder holding the filings |
| A revised draft may or may not fix earlier problems | Comparison | The timeframe of the earlier review |
| New documents arrive every week | Scheduled sweep | The timezone |

Pick a batch review for something like a quarter's vendor documents gathered in one folder. Ask for a table with one row per document, which bounds the work and returns it in a form you can check.

Choose the filing-list form when the team's list drives the work. Giving Claude the list together with the folder keeps its search to the relevant documents.

A comparison fits a revised draft. Claude finds the past by listing the channel's earlier sessions and reading them, so the request should say when the previous review happened:

```text
@Claude review the updated vendor agreement against the checklist, then compare with what the review in this channel found last month and post what changed.
```

Schedule the review when the same check applies to a steady flow of new documents, so nobody has to ask each time. Claude Tag schedules run in UTC, so write the timezone into the message, as in "every Monday at 9am Pacific".